The team behind a recipe app has just renamed a restored backup into place for self-hosted Claude Managed Agents. One developer wants PostgreSQL to be ready to plan queries against the restored data and asks whether anything remains to do after the renames.

One step completes the swap: run `ANALYZE`, which rebuilds the statistics that PostgreSQL plans queries with.

On Kubernetes, connect to `<database>` as `<role>`, the database and role named in the deployment's connection string, and run:

```sql
ANALYZE;
```

It may print warnings about system tables, and you can ignore those.

On Docker Compose, run it through the `postgres` container, which sets the two variables itself:

```bash
docker compose exec -T postgres sh -c 'psql -U "$POSTGRES_USER" -d "$POSTGRES_DB" -c ANALYZE'
```

In both setups the command targets the original database name, which after the swap belongs to the restored data.